**Q: I've always thought a Claude incognito chat disappears completely when I close it. Is that still true on my company's Enterprise plan?**

Not completely. An incognito chat is the temporary conversation that you open with the ghost icon when starting a chat outside a project. In Claude Team and Enterprise organizations, it doesn't contribute to memory and isn't visible in your chat history.

It does remain available to owners, since incognito chats are included in organizational data exports. These chats are also subject to your organization's data retention policies, and they are retained for at least 30 days for safety purposes. Incognito keeps a chat out of memory and history, but not out of the organization's export.